**Stuck on Office on the web. Any voice input for Claude?**

*Browser-only Word here. Options?*

Claude's own dictation won't work for you. In Claude for M365, the feature that turns speech into a prompt needs the desktop version of Excel, PowerPoint, Word, or Outlook, because browser-hosted add-ins have no access to the microphone. You still have two alternatives in Office on the web: the dictation built into your operating system, or the dictation feature of the Office application you're working in. Use either of those in place of Claude's dictation while you work in the browser.